**When a resumed request does not match the paused one**

Continuing a paused response on the Claude API beta Messages endpoint requires the new request to keep certain fields as they were and to append, in full, the blocks returned before the pause. If a required field changes or those blocks are incomplete, the server answers with HTTP 400. Its message identifies the first differing field, so the caller knows which value to restore; where blocks are the problem, the caller sends the complete set. The error code for this case is `resumption_request_changed`.